Why does the reply contain more than the request did? A developer of a knitting-pattern generator creates an agent on Claude Managed Agents with a short model description, then sees settings in the response that nobody typed.

```json
{
  "name": "Pattern writer",
  "model": {"id": "claude-opus-5-6", "effort": "high"}
}
```

This is expected. The `model` object has the shape `{id, speed?, effort?, inference_geo?}`, and the response to an agent create or update fills in omitted `model` fields with their defaults. It also echoes `effort` as an object such as `{"type": "high"}`. Code that compares request with response should look only at the fields it sent.

Updates need extra care. If the model `id` is unchanged, omitting `effort` leaves the stored level alone, while a changed `id` resets it to the new model's default. Supplying `model` without `inference_geo` clears the agent's geography pin.